An office trainer was about to reuse her onboarding slides for a third-party (3P) deployment of Claude Desktop. The slides showed Chat and Cowork as separate places to begin, but the app on her screen had a single starting point, and she needed to know which layout to teach.

The merged Chat and Cowork home became the default for 3P deployments in Claude Desktop v1.26832.0, released on 2026-08-06. In that layout, the "New" button starts either a chat or a task from one composer. The sidebar shows Home, which lists chats and tasks together, alongside Code. Her updated slides can tell staff to click "New" whether they want a chat or a task, and to look under Home for earlier items of both kinds.